A wiring probe is a one-off, end-to-end test of whatever mechanism an eval score depends on in a Claude-powered app: a memory store the agent writes to, a tool it should call, or a file it should read. It runs before any score is trusted. One form writes a value and reads it back through the same path the eval uses. Another confirms that the tool actually appears in the agent's tool list.